The closing-checklist skill in Anthropic's claude-for-legal corporate-legal plugin explains why certifying a closing is treated differently from tracking one. According to the skill, certifying that closing conditions have been satisfied, or producing a closing memo that asserts this, has legal consequences: "it's the signal that drives funds flow and post-closing obligations." The explanation appears in the message its consequential-action gate shows to non-lawyers.